**Q: New regulation just landed. `policy-monitor` in the `privacy-legal` plugin is the tool for that, correct?**

No, the skill for that is `reg-gap-analysis`. The `privacy-legal` plugin in Anthropic's claude-for-legal repository has different tools for different directions of change. Gap analysis (`reg-gap-analysis`) handles incoming regulations: it compares a new regulation with your current policy and practice and produces a remediation plan.

```
/privacy-legal:reg-gap-analysis [regulation]
```

The policy monitor (`policy-monitor`) handles internal practice drift, meaning cases where your organization's practice has moved away from its policy, and it drafts updates to the policy language. Use gap analysis when the change arrives from outside as a regulation, and the policy monitor when the change is in your own practice.